**Q: I figured every shopping flow in the commerce-agents reference comes with its own presentation tool. I'm about to add planning, memory and customer care, so I need UI for all three, right?**

Only two of them. In the anthropics/commerce-agents reference, `memory-personalization` has no presentation tools. It uses `save_memory` and `recall_memories` over a `MemoryStore`.

The other two flows do present. `planning-goals` uses `search_products` and presents with `present_plan` and `present_guide`. `customer-care` uses `get_orders`, `get_order_status` and `search_policies`, and it presents with `present_order_status` and `present_guide`. Note that `present_guide` appears in both. These are the tools that the commerce-builder plugin's `/add-commerce-flow` command wires for each flow.